**I've been leading teams for years and I suspect there's no tidy way to show that our use of AI tools improves business results. Is that what Slack found too?**

Your suspicion matches the view in Anthropic's article "Turning conversation into knowledge: how Slack builds human-agent teams." It says there is no clean way to prove that how people use AI tools leads to better business results, and it advises being ready to use your own judgment when measuring AI's value. Jaime DeLanghe, Slack's Chief Product Officer, said that connecting the two still takes "a lot of leaps of faith." The article adds that no dashboard or usage stat will prove the link for you.